`marketplace_sync_manifest_not_found` is an example value of `manifest_error_code` in the report from Validate Plugin Marketplace Archive:

```json
"manifest_error_code": "marketplace_sync_manifest_not_found"
```

`manifest_error_code` is a stable identifier for `manifest_error`, which is set when nothing could be validated: the archive could not be read, or `marketplace.json` is missing, malformed or over a limit. Both are null otherwise, and more codes may be added. The endpoint is in the Plugins API, which serves Claude Enterprise organizations and not Claude Platform (Claude Console) organizations or those with HIPAA readiness enabled.